Halfway through a trial of Claude Fable 5.1, a chess-coaching site rolls back to Claude Fable 5 while lessons are still open. It resends each lesson's full history, including the thinking blocks that hold the model's reasoning from past turns. The developer wonders whether that reasoning survives the rollback.

It does not. With the September 1, 2026 launch, thinking blocks from Claude Fable 5.1 and Claude Mythos 5.1 were preserved across turns only for the model that produced them or a newer one. When such a block is replayed to an earlier model, the API drops it. Claude Fable 5 is earlier than Claude Fable 5.1, so it never receives those blocks.

To keep the reasoning in play, the site should let lessons that began on Claude Fable 5.1 finish on that model or a newer one, and apply the rollback to new lessons only.